**Forum answer: "I have an MCP session in Go. How do I get Claude to use its tools?"**

Start by checking where the server lives. If it is remote and the Claude API can reach it, look at the MCP Connector, the feature meant for that case. You describe a session that your own program connected, which is what the `mcp` package in Anthropic's Go SDK (`github.com/anthropics/anthropic-sdk-go/v2/mcp`) works with.

With `session`, `ctx`, `client` and your request `params` in scope, collect the tools and pass them to the beta tool runner, which runs the tool use loop for you:

```go
defer session.Close()

var tools []anthropic.BetaTool
for mcpTool, err := range session.Tools(ctx, nil) {
    if err != nil { log.Fatal(err) }
    tool, err := mcp.NewBetaTool(mcpTool, session)
    if err != nil { log.Fatal(err) }
    tools = append(tools, tool)
}

runner := client.Beta.Messages.NewToolRunner(tools, anthropic.BetaToolRunnerParams{BetaMessageNewParams: params, MaxIterations: 5})
message, err := runner.RunToCompletion(ctx)
```

Three details deserve attention.

1. Keep both `if err != nil` lines. The first tests the error that `session.Tools` yields with each tool, and the second tests the one that `mcp.NewBetaTool` returns.
2. Each tool is built with `session`, and that session has to stay open until the runner is done. Put the `defer` immediately after you connect, in a function that returns only once the run has ended.
3. The runner call has nothing special in it. `tools` is a plain `[]anthropic.BetaTool`, passed the same way as tools you define locally.